**Progressive features in MCP**

"Features can be added to servers and clients progressively" is a design principle of the Model Context Protocol (MCP), specification version `2026-07-28`. The core protocol provides only minimal required functionality. Additional capabilities, meaning declared supported features, can be negotiated as needed, including through extensions to the protocol. Servers and clients evolve independently of each other, the protocol is designed for future extensibility, and backwards compatibility is maintained.